A data analyst called Renzo works at a media company that uses Claude through Google Cloud. He needs to remove a transcript file he stored earlier, and he is unsure where his project and workspace belong in the request.

For Google Cloud (Anthropic managed), the Files API's Delete File call, from the beta reference, carries both of them in the URL. The host is `claude.googleapis.com`, the location segment is `global`, and the usual `/v1/files/{file_id}` path follows `invoke`:

```bash
curl https://claude.googleapis.com/v1/projects/$ANTHROPIC_GOOGLE_CLOUD_PROJECT/locations/global/workspaces/$ANTHROPIC_GOOGLE_CLOUD_WORKSPACE_ID/invoke/v1/files/$FILE_ID \
    -X DELETE \
    -H 'anthropic-version: 2026-10-21' \
    -H "Authorization: Bearer $(gcloud auth application-default print-access-token)"
```

The bearer token is an access token that `gcloud auth application-default print-access-token` prints when the command runs. Renzo sets three variables first: the project, the workspace ID and the ID of the transcript file.